**Q: My Claude agent wrote its own multi-phase workflow and printed it for me. I'm new to this and honestly don't know what bugs to hunt for. Where do I start?**

With dynamic workflows in Claude Managed Agents (beta), the agent writes a workflow made of phases and writes prompts for the agents that do the work. Three checks are a good start. First, find any phase that depends on a list that can be empty. Second, trace the values each phase returns and flag those that no later phase uses or checks. Third, read how the prompts written for the workflow's agents define words like "passed" or "confirmed", and compare those definitions with what you meant.